A commercial lawyer who has just taken over his company's disputes described the business in detail when setting up a different legal plugin, and he would rather not do it twice. The in-house path of `/cold-start-interview`, the setup skill of the litigation-legal plugin (GitHub repository anthropics/claude-for-legal), avoids the repeat. If another `-legal` plugin already has a populated `## Company profile` block, the skill tells Claude to copy it rather than re-enter it.

That block belongs to Pillar 0 (Company profile), which holds team-level context:

- org or legal entity, and industry
- public, private or subsidiary status
- regulated status
- core jurisdictions
- headcount and legal team size
- key internal contacts (GC, CFO, HR lead, Comms, CISO, Board lit/audit chair), with names and when to loop them in
- the counsel's own name and reporting line